To keep logs small, a developer of a homework-help app switches on request comparison for one turn in ten. Nearly every sampled turn reports that the earlier message cannot be found.

Sampling is the cause. With cache diagnostics, the Claude API stores a fingerprint only for requests that include the `diagnostics` object, and it stores nothing for requests that omit it. The turn before each sample left no fingerprint, so the lookup returns `previous_message_not_found`. Include the object on every turn: `"previous_message_id": null` first, then the previous response's `id`. Sampling whole conversations rather than single turns fits this rule.

Each fingerprint holds only cryptographic hashes and token-count estimates, never raw prompt content. It is keyed by the response `id`, scoped to your organization and workspace, expires after a short period, and is not used for any other purpose.